# Troubleshooting unexpected numbers from Get Project Usage

These entries concern `GET /v1/organizations/analytics/projects` in the Claude API, which serves Claude Enterprise organizations whose API key has the `read:analytics` scope.

**A request for a recent day returns an error.** The data is probably not ready. It usually becomes available one day later, and the delay differs between queries. The error message states the latest available day, so retry with that date.

**Last Tuesday's figures changed since the first export.** This is expected, because values may shift by a few percent over the following days. Fetch recent days again to pick up revisions.

**Some projects never show up.** Check which kind they are. This endpoint reports only projects in the new projects experience, while `/apps/chat/projects` reports the classic ones.

**Rows grouped by RBAC group add up to more than the organization total.** With `group_by[]=rbac_group_id`, a user is attributed to every role-based access control group they held at any moment of each covered UTC day. Someone in two groups appears under both, so the rows overlap and do not form an exclusive partition.

**A `group_by[]` request returns 400.** Only `rbac_group_id` and `user_id` are supported, with at most 100 entries. A valid request returns rows that carry the dimension values as additional fields and continue through `next_page` like ungrouped ones.

**`estimated_overage_spend` does not match the bill.** The field is an estimate and not a billing number. It takes each member's daily metered overage spend, after discounts and before credits, and divides it among that member's projects in proportion to the list price of their sessions' requests in each. Usage outside any project is not represented. Check the unit too: it is a decimal string in the minor unit of `currency`, meaning cents for USD, and a date-range request returns the window's sum.

**`estimated_overage_spend` is null.** Spend reporting is not enabled for the organization, or spend data is temporarily unavailable.